While trimming a shell script that test-uploads his studio's zipped plugins, Hiro wonders which headers he can delete. He has seen a beta header mentioned and is unsure whether it is mandatory.

For Validate Plugin Marketplace Archive in the Plugins API, `anthropic-beta: ce-plugins-2026-09-01` is accepted but not required. A request that omits it must send `anthropic-version`. This call takes that route, authenticating with a bearer header:

```bash
curl https://api.anthropic.com/v1/organizations/plugin_marketplaces/validate_archive \
    -H 'Content-Type: multipart/form-data' \
    -H 'anthropic-version: 2026-10-21' \
    -H "Authorization: Bearer $ANTHROPIC_API_KEY" \
    -F 'archive=@/path/to/archive'
```

Hiro can therefore drop the beta header as long as the version header stays. The key is an Admin API key with the `read:plugins` or `write:plugins` scope. Only Claude Enterprise organizations have the Plugins API; Claude Platform (Claude Console) organizations and those with HIPAA readiness enabled do not.